**Berth assignments stall at the marina**

The marina office runs an old desktop program with no API, so an agent clicks through its screens to assign berths. The developer upgrades the agent to Claude Opus 5.5 on the Claude API. She keeps the tool definition of type `computer_20251124` and confirms that its beta header is still attached. The first request returns a 400 `invalid_request_error` that starts with:

```text
'claude-opus-5-5' does not support tool types: computer_20251124.
```

The agent relies on computer use, an Anthropic-defined tool that comes in versions, and a model rejects any version it doesn't accept. Claude Opus 5.5 on the Claude API does not accept `computer_20251124`, and sending that version's beta header doesn't change the result. The tool type in the request is what has to change. The same error message lists the types that the model accepts after the words `Did you mean one of`.